**Q: We run services in Ruby, TypeScript and C#, with a Go one coming. Are the memory methods spelled the same in every SDK?**

The structure is shared, but casing and some verbs differ. These are the create, update and retrieve calls for memories in Claude Managed Agents memory stores (beta):

| SDK | Prefix | Create | Update | Retrieve |
|---|---|---|---|---|
| Python, Ruby | `client.beta.memory_stores.memories` | `.create()` | `.update()` | `.retrieve()` |
| TypeScript | `client.beta.memoryStores.memories` | `.create()` | `.update()` | `.retrieve()` |
| C# | `client.Beta.MemoryStores.Memories` | `.Create()` | `.Update()` | `.Retrieve()` |
| Go | `client.Beta.MemoryStores.Memories` | `.New()` | `.Update()` | `.Get()` |

Go and C# look alike because they have the same prefix and the same `Update()`. They split on the other two operations: Go creates a memory with `New()` and fetches one with `Get()`, whereas C# uses `Create()` and `Retrieve()`.